Priya administers her company's Anthropic organization and wants a setup script that lets the deployment pipeline obtain Claude API access from its own identity. She puts the Admin API key she uses for other scripts into the request, and the call does not go through.

The endpoint she needs is Create Federation Rule in the Claude API's beta organization endpoints: `POST /v1/organizations/federation_rules`. It creates a federation rule owned by her organization, meaning a rule that lets an outside identity exchange its token for an Anthropic access token. The endpoint does not accept Admin API keys. It requires an OAuth access token carrying the `org:admin` scope, which comes from one of two places: a workload identity federation rule, or this login command:

```bash
ant auth login --scope org:admin
```

Priya sends the resulting token in an `Authorization: Bearer` header in place of the Admin API key.